Labels, SmPCs, EPARs, review documents and regulatory history have been parsed into 466K+ document sections that back 7K+ FDA and EMA approvals, according to the Claude marketplace listing for the Amass Connector. Of the connector's six data collections, which Amass calls Cores, the one holding these approvals and their parsed regulatory documents is RegulatoryCore.